**Q: What does the buying-committee result look like?**

The Common Room account-research skill has Claude return a role map table, followed by two further parts called Gaps and Candidates. The table has five columns:

```
Role | Contact | Title | Engagement | Source of role
```

Role is one of Champion, Economic Buyer, Technical Evaluator, End User or Gatekeeper. A role is taken from the contact's Spark persona in Common Room when one is present, and otherwise it is inferred from title and activity and marked as inferred. Gaps are named against the roles the deal needs, and Candidates shows two or three Prospector contacts for each gap.